The `effort` field inside `output_config` sets how deeply Claude Opus 5.5, Claude Opus 5.6 and Claude Sonnet 5.6 think, and its default is `medium`. A Claude API request to these models can omit `thinking` and choose a level:

```json
{"output_config": {"effort": "high"}}
```

Sending `thinking: {type: "disabled"}` or `budget_tokens` to these three models instead fails with a 400, `"thinking.type.disabled" is not supported for this model`.